A mobile team agreed in a hallway chat to stop using an old date library, and the lead, Priya, confirmed it privately in a DM to one engineer. Later someone tagged Claude in the team's Slack channel for a fix, and the work showed no awareness of the agreement.

Claude Tag, which is Claude tagged in from Slack, had no way to know. It can use anything a team writes down as context, including decisions, conventions and postmortems. Knowledge that lives in DMs, or that was only said aloud, is invisible to it. Priya's fix is to write the decision where the team works, for example as a message in the channel that states the rule about the date library. Once the decision is written in the open, it is context that Claude can use.